**Why a validation response reports 10 rather than 300**

Marketplace validation counts against the 300-per-minute read limit of the Plugins API (Claude Enterprise), but the rate-limit information on its response describes the tighter validation limit of 10 requests per minute. A refusal with `429` changes this: the information then refers to the limit that actually turned the request away. In each case the values arrive in the `anthropic-ratelimit-requests-*` response headers.